**Test groups are visible to every Enterprise child organization admin**

If a Claude parent organization connects a test identity provider, such as Okta Preview on a sandbox domain, the groups it syncs are not hidden from child organizations. Each Enterprise child organization admin sees them, along with the synced groups of all other identity providers under the same parent. This holds until group availability is available. It is a condition to keep in mind with the multiple identity providers beta, which is open to parent organizations in centralized management on Enterprise plans and Claude Platform.